A database administrator at a shipping firm hands Tomasz a connection string that lists two hosts and carries a generated password with a `#` in the middle. Tomasz pastes it into the config for the server that signs developers in to Claude Code, and the process exits at boot.

Claude apps gateway reports `store.postgres_url in <path> is not a URL the gateway can read` when it can't parse the Postgres URL. Versions before v2.1.290 print only a bare `Invalid URL` or `URI error` for the same problem. Tomasz's string shows two example causes: it names more than one host, and its password contains an unencoded `/`, `?`, `#`, or `%`.

He makes two edits in `gateway.yaml`. First he cuts `store.postgres_url` down to one host. Then he takes the password out of the URL and puts it in `store.password`.